# Decision Guide: Choosing the `role` for a Zoom Meeting SDK Signature

Every Zoom Meeting SDK signature, a JWT (JSON Web Token) that authenticates a user joining a meeting, includes a `role` claim. The Meeting SDK authorization reference in the Zoom plugin of Anthropic's `knowledge-work-plugins` repository defines two values for it.

- **Is the user joining as an attendee?** Use `role` 0, the Participant role.
- **Is the user joining as host?** Use `role` 1, the Host role. Joining this way requires either the host key or being the meeting owner.
- **Does the user have neither the host key nor ownership of the meeting?** The condition for Host is not met, which leaves Participant.

The chosen number is the last argument of `generateSignature(sdkKey, sdkSecret, meetingNumber, role)`, the function in the reference's server-side Node.js example, which relies on the `jsonwebtoken` package:

```javascript
const jwt = require('jsonwebtoken');

function generateSignature(sdkKey, sdkSecret, meetingNumber, role) {
  const iat = Math.floor(Date.now() / 1000) - 7200;
  const exp = Math.floor(Date.now() / 1000) + 10;

  const payload = {
    sdkKey: sdkKey,
    mn: meetingNumber,
    role: role,
    iat: iat,
    exp: exp,
    tokenExp: exp
  };

  return jwt.sign(payload, sdkSecret, { algorithm: 'HS256' });
}
```

Five other claims accompany `role` in the payload. `sdkKey` carries the SDK Key and `mn` carries the meeting number. The remaining three are timestamps: `iat` records when the token counts as issued, `exp` is the expiration, and `tokenExp` is the token expiration. A host signature and a participant signature are built the same way and signed with the SDK Secret under `HS256`, with the `role` argument set to 1 or 0.